To get a review of a Canva design's visual hierarchy or its accessibility, a user can ask Claude in ordinary conversation and receive structured feedback on those two aspects. Reviewing designs is among the tasks named in the Canva plugin's listing in the Claude plugin marketplace, alongside creating, editing, resizing and brand-checking them. The part of the plugin that supplies this review is its design-feedback skill.